Output of the `/legal-clinic:draft` skill in Anthropic's claude-for-legal repository carries a notice headed "Before this leaves the clinic." It warns that filing the draft with a court or agency, or sending it to a client or opposing party, has legal consequences for the client. A licensed supervising attorney therefore reviews, edits and signs off before the document goes out. The AI-assisted draft header at the top of the document is to be stripped only after that sign-off.